An access policy on the Okta custom authorization server is what permits a service app to ask for a scope. In a setup for Claude API Workload Identity Federation, the policy needs at least one rule that allows the service app to request the scope defined for it, for example `anthropic.access`. Creating the policy is a separate step that follows defining the scope, and both are part of configuring the server.